The tool call test for a Claude Enterprise MCP tunnel has an extra rule when the tunnel runs on several clusters or hosts. Read the proxy log on each of them, and repeat the call until each one shows a new `request completed` line. The exception is a procedure that names the install to test.